GitHub and Stripe both appear in SEP-2567, the sessionless Model Context Protocol (MCP) proposal created on 2026-03-11, as official remote servers where a create tool returns an ID that other tools take. On the GitHub server, `create_pull_request` returns a PR number, and `pull_request_read`, `update_pull_request` and `merge_pull_request` accept it. On the Stripe server, `create_customer` returns a customer id, and `create_invoice` and `list_subscriptions` accept it.